**Deciding which Zoom surface to build on**

A product idea or integration goal for Zoom could be built on the REST API, Webhooks, WebSockets, the Meeting SDK, the Video SDK, the Zoom Apps SDK, Phone, Contact Center or MCP. Picking the right one of these building surfaces for a particular use case, and laying out the tradeoffs behind the choice, is the purpose of one skill in the partner-built Zoom plugin for Claude. That skill, stored in anthropics/knowledge-work-plugins on GitHub, is named `plan-zoom-product`.